Ingrid, a research software engineer, stopped her local server and later archived one conversation while tidying her list in the browser. She now needs exactly that conversation back and nothing else.

Claude Code's Remote Control server, `claude remote-control`, connects sessions on her machine to claude.ai/code and the Claude app, and it can restore one chosen session. She finds the ID in the session's URL at claude.ai/code: it is the text after `/code/` and before any `?`. Then, in the same directory, she runs:

```bash
claude remote-control --session-id <id>
```

Only that session comes back, and the process exits when the session ends. Because she archived it in the meantime, her version matters: on Claude Code v2.1.228 or later, `--session-id` unarchives the session, and so does `--continue`.